Years ago, the team behind a museum audio-guide app added a host firewall rule letting every workload query the cloud provider's own name server. Now their script-editing agent, on self-hosted Claude Managed Agents for Kubernetes, can't get a sandbox in its restricted network setup.

With `egress.mode` set to `closed` or `gateway`, a sandbox pod tries the cloud DNS addresses on TCP port 53 and won't start if one is reachable:

| Provider | Addresses |
| --- | --- |
| Google Cloud | `169.254.169.254` |
| Amazon VPC | `169.254.169.253`, `fd00:ec2::253` |
| Azure | `168.63.129.16` |

The `worker` container logs `refusing to start: this pod can still reach` and then the address. Because the team's own rule opens it, the fix is to exclude sandboxes from that rule. The same fix applies when a network policy of your own, instead of a firewall rule, opens a tested address.